The error tool result is the form in which a wrapped MCP tool's failure reaches the model in a Claude Managed Agents (beta) self-hosted sandbox. The worker, acting as MCP client, posts one when the server reports a tool error, and the model can react to it. Errors have a second origin as well: MCP content that tool results have no equivalent for, such as audio blocks and resource links, surfaces as an error.